**Q: A setting flipped in my app right after Claude returned a tool call. I want to tell it through a system message. Now or later?**

Slightly later. In the Claude API, on a model that accepts system messages, a `role: "system"` entry goes after the newest user message. Right now Claude's turn is last in `messages`, so you have to wait until the next user message is in place.

In a tool loop the wait is short, because a user message carrying tool results counts. Run the tool, append the user message with its results, and add the system message directly behind it. The order is assistant turn, user message, system message. A request that breaks the placement rules for system messages gets a 400 error.